# Release retrospective: Quick Entry, GitHub tools and marketplaces in Claude Desktop v3.6556.1

Claude Desktop v3.6556.1 shipped on 2026-10-22. Three of its managed configuration changes concerned what Claude can receive, what it can write, and which plugins stay installed.

On the input side, administrators gained two booleans for Quick Entry. The key `quickEntryScreenshotsEnabled` governed whether screenshots of the screen and other apps are allowed, and `quickEntryFileSharingEnabled` governed whether sharing files open in other apps is allowed. Those are the MDM names for plist or registry deployment. In JSON, for a local file or bootstrap remote configuration, they were `workspace.quickEntry.screenshotsEnabled` and `workspace.quickEntry.fileSharingEnabled`.

The GitHub connector, a `managedMcpServers` entry with `server: "github"`, became stricter about writing. Nine more write tools started asking before every call, including `label_write`, `issue_write` and `pull_request_review_write`. An administrator could still allow them with a key in the entry's `toolPolicy` that held the tool's exact name, or with `"*"`. The tool `actions_run_trigger` got a firmer rule: it asked before every call whatever `toolPolicy` said, although the policy could still block it. Five days later, v4.29.0 (2026-10-27) put `pull_request_review_write` under that firmer rule too.

Plugin marketplaces, listed in `allowedPluginMarketplaces`, became easier to relocate. Moving an entry to a new source kept its installed plugins when the new entry's `expectedName` was the old marketplace's name and was set in the same change as the move. This protection did not cover plugins that the marketplace takes from another repository, which were still uninstalled.